Appointment reminders for a veterinary clinic come from a small service that makes plain HTTP calls with no SDK. Its developer has the URL for Claude Models on Google Cloud (Anthropic managed), the Claude API run by Anthropic and reached through a Google Cloud project, but doesn't know how a request proves who is calling.

Every request carries a Google OAuth 2.0 access token in an `Authorization: Bearer` header, and that token has the `https://www.googleapis.com/auth/cloud-platform` scope. The `x-api-key` header must not be sent. On a machine with the gcloud CLI, this prints the header line to send:

```bash
echo "Authorization: Bearer $(gcloud auth application-default print-access-token)"
```

The token comes from Application Default Credentials. Access tokens are short-lived, so the reminder service should generate a new one when it needs it instead of storing one.